**Can deleting a project touch chats outside it?**

*I believed projects in the new projects experience hold remote sessions instead of chats, so deleting one through the Compliance API can't affect any Claude Enterprise chat. Correct?*

The first half is right, but the conclusion is not. Delete project can affect two kinds of chats: chats of a classic project that was upgraded, and chats opened from a Cowork session. These chats can belong to any project, or to no project at all. The delete response does not name them, so it won't tell you afterward which ones were touched. Before deleting, list the project owner's chats with List chats, passing the owner's ID in `user_ids[]` and no `project_ids[]`, and export what you need.